`<system-reminder>` is the pattern of writing operator instructions as ordinary text inside a user turn of a Claude API request. Its weakness is prompt injection: anything that writes to user-visible input can forge text in user or tool content, including text that looks like such a reminder. The replacement is a mid-conversation `role: "system"` message in `messages[]`, the non-spoofable operator channel. Both forms have the same caching profile, so switching does not change how the prompt caches. The replacement requires a supporting model and platform, and Claude Sonnet 5 lacks it.